Paths under `/mnt/memory/` that fall outside a store's own directory are off limits as scratch space in a self-hosted Claude Managed Agents sandbox (beta). The worker's file tools refuse writes to them. A shell command may put a file there, but the worker never syncs that file to any memory store. Only the store directories, such as `/mnt/memory/user-preferences/` for a store named "User Preferences", are connected to stored memories.